**Why an `asyncRewake` hook script can fail to run in Claude Code**

Suppose a shell-form `asyncRewake` hook in Claude Code calls an interpreter, `python3` for instance, and passes it a path placeholder with no quotes around it. If the placeholder resolves to a path containing a space, the script doesn't run. Claude Code reports the problem in the conversation view with a notification that leads with the event name and identifies the script. For a `Stop` hook whose script is `check.py`, the text is `Stop hook needs quotes around a path with a space (check.py)`.